Until Anthropic switches it on for a given Claude Enterprise organization, that organization's Claude Code use has no coverage from the Enterprise zero data retention (ZDR) offering. Enablement is done organization by organization. The offering should also not be confused with Legacy ZDR, the Claude API arrangement, since the two are separate. Its full name is ZDR for Claude Code on Claude Enterprise.